**Briefing: what a Slack channel digest contains**

Teams using the partner-built Slack plugin from the GitHub repository anthropics/knowledge-work-plugins can ask for a summary of several channels at once through its channel-digest command. The command is defined in the file partner-built/slack/commands/channel-digest.md, and its purpose is to produce a digest of recent activity across multiple Slack channels. According to the plugin's README, using the plugin requires Cursor IDE or the Claude Code CLI, plus access to a Slack workspace where the workspace admin has approved MCP integration.

The layout of the digest is fixed. At the top sits a heading carrying the current date, `*Channel Digest — <today's date>*`. Each channel then gets a heading of its own in the form `*#channel-name*`, and that channel's summary points are listed as bullets directly below it:

```
*Channel Digest — <today's date>*

*#channel-1*
- Summary point 1
- Summary point 2
```

Further channels repeat the same pattern of heading and bullets.

Content is limited as well as layout. For every channel, Claude is told to summarize the key activity, meaning the main topics under discussion, the decisions made, the questions raised and any notable messages. No channel may take more than 3-5 bullet points, and the instruction "Focus on what's actionable or noteworthy" governs which items earn one of those places. A reader scanning the result sees one short, dated list per request, divided by channel.